**Q: A reviewer wants to read what's inside a particular skill version, not only its name. Is read-only access enough, or does content need a higher role?**

Read-only access is enough. On Claude Models on Google Cloud (Anthropic managed), the IAM permission `skills.get` authorizes four routes, and the content route is one of them:

- `GET /v1/skills/{skill_id}`
- `GET /v1/skills/{skill_id}/versions`
- `GET /v1/skills/{skill_id}/versions/{version}`
- `GET /v1/skills/{skill_id}/versions/{version}/content`

Listing the skills themselves with `GET /v1/skills` takes `skills.list`. Every predefined role holds both permissions, so `roles/claude.viewer` lets your reviewer find the skill, go through its versions, and fetch a version's content, as `roles/claude.user` and `roles/claude.admin` also would.